Identifier validation in the plugin-dev agent-development skill governs the name of a Claude Code plugin agent. The identifier must be 3-50 characters long, contain only lowercase letters, numbers and hyphens, and start and end with an alphanumeric character. Underscores, spaces and special characters are not allowed. The skill illustrates the rules this way:

```
✅ Valid: code-reviewer, test-gen, api-analyzer-v2
❌ Invalid: ag (too short), -start (starts with hyphen), my_agent (underscore)
```